**In Go I changed `client.Models.List` to `client.Beta.Models.List`. Is that the whole fix for sending betas?**

That's half of it. The Claude Go SDK for API version `2026-10-21` (v2) needs the beta service and the beta params type together, so swap `anthropic.ModelListParams` for `anthropic.BetaModelListParams` as well:

```go
page, err := client.Beta.Models.List(ctx, anthropic.BetaModelListParams{
	Betas: []anthropic.AnthropicBeta{beta},
})
```

The non-beta structs `ModelListParams` and `ModelGetParams` have no `Betas` field anymore, so a beta can't be set on either of them. Expect a different result type too: methods on `client.Beta.Models` return `BetaModelInfo`, where methods on `client.Models` return `ModelInfo`.